Whether agents and services share a common layer, and how far that layer extends, is the question Anthropic uses to tell apart the ways of wiring an agent to an outside system. Teams, Anthropic observed, tend to converge on three options: having the agent call an API directly, having it run a command-line interface (CLI), or connecting it through the Model Context Protocol (MCP). This comparison appears in "Building agents that reach production systems with MCP," which Anthropic published on April 22, 2026.